**Getting `Your organization's launcher on <host> didn't start Claude Code during setup` over SSH. Meaning?**

Your corporate launcher failed the version check on the SSH host. Claude Desktop on 3P's remote server runs the launcher there with the Claude Code engine's path and `--version`, and it allows a limited time. Unless that run ends with status 0 within the limit, the Code session doesn't start.

The card appears when the run failed before the time limit was reached. Confirm that the launcher runs the given path with `--version`, exits with Claude Code's status, and tolerates missing session variables such as `ANTHROPIC_BASE_URL`, which Claude Desktop doesn't pass to this run.